To keep users informed while an agent works, an application written for Claude Opus 4.1, Claude Opus 4.5 or Claude Opus 4.6 may force the model to produce status messages. On `claude-opus-5-6`, replace that technique with progress updates. The change belongs to Messages API migrations to Claude Opus 5.6 from those three models, and it isn't listed for Claude Opus 4.7 or newer Opus models or for the Sonnet starting models.